**`--transform` in the `ant` CLI**

`--transform` is a global flag of `ant`, Anthropic's command-line tool for the Claude API. It takes a GJSON path, an expression that selects or reshapes fields in a JSON response. On a list endpoint, the path is applied to each item separately and not to the envelope (the page object that wraps the items). The one exception is `--format raw`, where the path runs on the whole page.

```sh
ant beta:agents list --transform '{id,name,model}' --format jsonl
```

This command lists Managed Agents (a beta resource) and keeps only the `id`, `name` and `model` of each agent.